Creating, editing and submitting are all outside the scope of a Claude marketplace plugin built for Lithuanian and EU legal search, because its listing describes it as read-only. An account with the service is a condition of use, and both free and paid accounts meet that condition. The plugin with these terms is Vasara, so the account in question is a Vasara account.